**Q: Before my team installs the Dx Reporting plugin for Claude, can you tell me exactly which skills and agents come with it? We want the names.**

The Dx Reporting plugin from the Claude marketplace ships six skills for DevExpress XtraReports work:

- `devexpress-reports-aspnetcore`
- `devexpress-reports-blazor`
- `devexpress-reports-core`
- `devexpress-reports-winforms`
- `devexpress-reports-wpf`
- `devexpress-visual-studio-rider-report-design`

Four of these target an application framework (ASP.NET Core, Blazor, WinForms and WPF), one covers building reports in code with the runtime API, and one covers layout code in Visual Studio and JetBrains Rider. The plugin also has a single agent, DevExpress Report Designer Expert, and a connector named Dxdocs that connects to `api.devexpress.com`.